A small helper process writes a new JWT to disk for a food-truck directory's menu summarizer. The helper crashed at lunchtime, unnoticed, and later the summarizer's sign-ins began returning `401 authentication_error`. Restarting the summarizer changed nothing.

The summarizer uses Workload Identity Federation, exchanging its identity provider's JWT for an Anthropic token. Anthropic tolerates an `exp` (expiry) claim in the past only within a 30-second skew window. Beyond that window, the exchange fails with this `401`.

Two checks apply: that the identity provider is projecting a fresh token, and that the Anthropic SDK is rereading the token file. The SDK rereads the file at `ANTHROPIC_IDENTITY_TOKEN_FILE` on every exchange, so a file that nothing refreshes keeps supplying an expired JWT. Decoding the token shows the old `exp`, and reviving the helper restores fresh tokens.